Viktor is writing a Claude Code mod, a plugin with hooks, that weighs in on tool permissions. His hook could not tell whether a check came from the main session or from a subagent, and it could not see what approval the organization demanded for a tool, so he kept his own list.

Claude Code 2.1.290 (October 5, 2026) supplied both pieces on the `tool.check` event of plugin hooks. It added `agentId` to the event, which lets a hook tell a subagent's permission check from the main session's. It also added `ceiling` to the question and the verdict that a mod's `tool.check` hook reads; this field names the approval an organization requires for a tool.

On that version or later, Viktor reads `agentId` to treat subagents differently and reads `ceiling` in place of his hand-kept list.